Part two of a sailing-course textbook was on its way when the developer's server lost its connection. Part one had ended at the output limit, and the publishing tool had sent a follow-up request carrying the token that Claude's stream supplied. Now that follow-up is the one that broke.

The tool uses Resumable Messages, a beta feature of the Claude Messages API in which a stream that reaches `max_tokens` or the server timeout can supply a resumption token in its `message_delta` event. A failure during the resuming request has a dedicated step: send that request again with the same token.

In practice, the tool should keep the token and the request at hand until the resumed stream finishes, so that a retry can repeat both. This step applies when the request enables Resumable Messages and the failed stream belongs to a request that sent a resumption token.